**Briefing: why always-on agents returned in late 2026**

**Subject.** Always-on agents run indefinitely, keep track of context across sessions, and act without direct supervision. William Hu defined them as stateful and proactive in "Building always-on agents," a Claude Platform guide that Anthropic published on November 13, 2026.

**The trend.** The guide reported a resurgence of these agents over the preceding few months and credited it largely to recent model advancements that made them more practical to run.

**Two causes.** Judgment came first. According to the guide, the latest models at that time were more reliable at understanding user intent and at knowing when to check in. Cost came second: intelligence was becoming cheaper, and long-horizon tasks were benefiting the most.

**The figure cited.** On one long-horizon coding benchmark, Opus 5.5 cost 78% less per solved task than Opus 5. For typical workloads, the reduction was 40%. The 78% number belongs to that single benchmark.

**What a team has to build.** An always-on agent does not need a different core loop, since it shares the one that other agents use. The difference lies in the surrounding architecture, whose parts determine when the agent wakes, what persists between runs, and how results get to the user. The guide lists five core primitives for this job: an event inbox, timers, memory, permissions, and an outbox.